Subtitles on a streaming radio scheduling agent should light up the moment `claude-fable-5-2` says what it will do next. The developer inspects `content_block_start` for text and always finds none.

A progress update, Claude's note before a tool call (beta), opens with empty `thinking` and `signature` fields. Its text follows in `thinking_delta` events, then a `signature_delta` arrives, all before the tool call's block opens:

```sse
data: {"type":"content_block_start","index":1,"content_block":{"type":"thinking","thinking":"","signature":""}}

data: {"type":"content_block_delta","index":1,"delta":{"type":"thinking_delta","thinking":"Tokens in auth.py last an hour. Checking whether session.py refreshes them."}}

data: {"type":"content_block_delta","index":1,"delta":{"type":"signature_delta","signature":"Es8CCkYICxIM..."}}
```

With thinking `display: "updates"` and the `thinking-display-updates-2026-08-18` beta, the client treats a block as an update as soon as one of its deltas has text. Several seconds of silence before an update are normal and do not indicate a stalled stream.